# Worked example: a reporting and handoffs channel in Claude Tag

Many uses of Claude Tag, Anthropic's way of bringing Claude into Slack channels, are reactive: something happens and Claude responds. The Claude Tag guide for startups (November 13, 2026) treats routine reporting as a different kind of work, which Claude owns on a schedule the way a teammate owns a recurring deliverable. With Routines, someone describes the outcome once, and Claude runs it every time and posts the result where the team already works.

**Setup.** Suppose a team wants briefs before each quarterly business review (QBR) and a handoff when a deal closes. From the guide's example channels it would choose #qbr-prep and #customer-handoffs; the other two are #sales-pipeline and #standup-summary. The listed connectors are Notion, Google Drive, Gong, Salesforce and Gainsight. The suggested threads and routines are a pre-QBR brief, a deal handoff and an end-of-day status draft.

**Instruction.** The team posts this text and names a person in place of [owner].

```text
@Claude remember for this channel: draft each recurring report from our threads, docs, and data, and link your sources. Lead with what changed and what needs a decision. Separate what you verified from what you assumed, and flag anything missing instead of filling the gap. Post the draft in its own thread for [owner] to edit. Nothing goes out until a person approves it. If a report keeps getting the same edits, suggest updating these instructions.
```

**A real counterpart.** When the guide appeared, Valence was setting Claude up to brief its team before every QBR on customer health, open deals, blockers and next steps. It was also working to smooth the handoff from sales to customer success. Sameer Bansal, principal AI engineer at Valence, said: "When a deal closes, Tag builds the handoff from the deal history, calls and contract: who's who, what was promised, what's customized, and what's still open. Customer success then reviews it before their kickoff."